To avoid a `slack_channel_enabled` error when Terraform removes a Claude Tag channel, find out beforehand whether Claude is on there. What the channel stores isn't always the answer, since it can inherit the value. The effective value is what you need, and the channel's data source provides it in `settings.enabled` once you add `include_inherited = true`. Claude Tag's API is available in beta to Claude Enterprise organizations only.